Portfolio-rebalance-review, in Anthropic's Claude for Financial Advisors plugin, is meant to make only one kind of write: the saved portfolios that its analytics read. One is the current book, the client's existing holdings. The other is the proposed book, saved when the advisor asks for the current-against-proposed comparison. Each save happens only with the advisor's agreement. The skill saves no proposals or models to the analytics platform and makes no change to the platform's advisory-fee preference.